A product manager has kept one cloud session going for a long stretch and needs a report Claude produced near the beginning. She has been scrolling back through the whole conversation to find it.

Outputs, the list of what a session produced in Claude Code on the web, is the better place to look. Claude Code 2.1.336, released December 3, 2026, added a Show earlier files button there, which looks for older files in long cloud sessions and long Remote Control sessions. She can press it to look for the early report instead of scrolling.

The same release changed the ordering in Outputs: published artifacts appear above files. If the thing she wants was published as an artifact, she should check the top of the list first.